Mei, a site reliability engineer, has a note with her identity provider's name written out in full, starting with `//iam.googleapis.com/`. She is about to paste the whole string into a GitLab variable for the job that runs Claude on Google Cloud.

That value is too long. In Claude Code for GitLab CI/CD (beta, maintained by GitLab), the job for Google Cloud's Agent Platform expects `GCP_WORKLOAD_IDENTITY_PROVIDER` to hold the Workload Identity provider's resource name with that prefix removed:

```text
projects/123456789/locations/global/workloadIdentityPools/my-pool/providers/my-provider
```

The example job puts the prefix on by itself when it writes its credential configuration:

```json
"audience": "//iam.googleapis.com/${GCP_WORKLOAD_IDENTITY_PROVIDER}"
```

Had Mei stored the full string, the prefix would appear twice in `audience`. She trims her value so that it begins at `projects/` and saves the variable.